**Sending pre-fetched passages and a question in one Python call**

To have `claude-opus-5-6` answer from several passages you already hold, make a single Messages API call whose user turn lists the passages followed by the question. No tool definition is involved. In Anthropic's Python SDK, each passage is a `SearchResultBlockParam` with `citations={"enabled": True}`, and plain text is a `TextBlockParam`. Both types live in `anthropic.types`.

```python
from anthropic import Anthropic
from anthropic.types import SearchResultBlockParam, TextBlockParam

client = Anthropic()

content = [
    SearchResultBlockParam(
        type="search_result",
        source="https://docs.company.com/api-reference",
        title="API Reference - Authentication",
        content=[
            TextBlockParam(type="text", text="Keys can be generated from the dashboard.")
        ],
        citations={"enabled": True},
    ),
    SearchResultBlockParam(
        type="search_result",
        source="https://docs.company.com/quickstart",
        title="Getting Started Guide",
        content=[
            TextBlockParam(type="text", text="Initialize the client with your API key.")
        ],
        citations={"enabled": True},
    ),
    TextBlockParam(type="text", text="Where do I get a key, and how do I use it?"),
]

response = client.messages.create(
    model="claude-opus-5-6",
    max_tokens=1024,
    messages=[{"role": "user", "content": content}],
)
print(response)
```